**I just deleted a memory store and the response has an ID in it. Can I use that to look the store up again?**

No. In the `BetaManagedAgentsDeletedMemoryStore` object that the Claude API returns from its beta Delete a Memory Store endpoint, the `memory_store_id` field holds the ID of the store that was just deleted. It is a string in the `memstore_...` format, and it tells you which store the confirmation is about.

That store is no longer retrievable, and neither are its memories or their versions. Deleting a memory store with `DELETE /v1/memory_stores/{memory_store_id}` can't be undone, so the returned ID points to something that has been removed.